**Cancelling a Claude plan that was a present**

Dev was paying for Claude himself when his sister gave him a plan for his birthday. Now he is trimming expenses and thinks about cancelling, though he suspects he may change his mind next week and want everything back as it was.

Two rules apply to a gifted Claude plan. First, if Dev cancels it, he keeps the plan until the gift's end date, and then his account moves to the Free plan. Second, changing his mind doesn't fully undo the cancellation. If he resubscribes before the end date, the gift still ends on that date, but the paid plan he had before the gift won't restart. Dev should decide with that in mind, because his earlier paid plan does not come back just because he resubscribed in time.